The Recommended next steps part of the memo from Anthropic's ip-legal clearance skill (claude-for-legal repository) lists specific actions and also includes a routing line. That line directs the trademark triage to the trademark outside counsel or in-house IP counsel named in the practice profile, which is stored at `~/.claude/plugins/config/claude-for-legal/ip-legal/CLAUDE.md`. The practice profile is the file written by the plugin's cold-start interview.